A layout designer at a research firm is planning pages for an upcoming first-time coverage report. She asks how many graphics to expect, in which file formats, and how early they can be made.

If the team uses the initiating-coverage skill from Anthropic's anthropics/financial-services repository, the graphics come from Task 4, Chart Generation, the fourth of five tasks. It produces 25-35 charts in PNG/JPG format and delivers them as a single .zip file, with no other documents attached.

Timing depends on the prerequisites. The skill's task table lists Tasks 1, 2 and 3 (company research, financial modeling and valuation analysis) plus external data as requirements for Task 4, and Claude is told never to execute it without verifying that the required inputs exist. The designer's charts therefore arrive only after the valuation is done and someone explicitly requests Task 4.